Every morning Devon, an account manager at a software reseller, copies a customer's background into Claude and asks for talking points before a call. He wants the preparation routine written down once, but the customer details differ each time.

In the Claude apps, a Skill can reference knowledge that is stored in a Project, which covers his case. A Project holds reference files that Claude uses across its conversations, and a Skill encodes the steps Claude follows for a task. Devon uploads his customer profiles to a project's knowledge base. He then starts a new chat, tells Claude he wants a "customer call prep" skill, answers its interview questions, and clicks Save skill on the file it generates. That skill can pull from the profiles in the project. Skills are available on all plans, provided Code execution and file creation is turned on.